Priya, an English-speaking engineer, shares an office with Joost, who prefers reading Dutch. She has found a news add-on for Claude and wants to send him a description that he can read in his own language, without translating it herself.

No translation is needed, because the NOS connector's listing in the Claude marketplace is presented in both English and Dutch. Its tagline carries the two languages on one line: "View the latest news - Bekijk het laatste nieuws".

The description is doubled in the same way. The English version begins "Stay up to date with the NOS connector in Claude," and the Dutch version begins "Blijf bij via de connector van NOS in Claude." Both say that users can ask news questions and get answers based on the best of nos.nl. Priya only has to send Joost the address claude.com/marketplace/plugins/nos.